**Why newer checkpoints have an extra line**

A developer of a hotel booking assistant archives every checkpoint, the signed statement of log contents, from his organization's Access Transparency transparency log (beta, read through the Compliance API). He notices that files from February 5, 2027, onward end with two signature lines, while older files end with one.

This is expected. On 2027-02-05 a second key begins signing next to the ECDSA key `1dff5fe4`:

- Algorithm: `ml_dsa_65`
- Key hash: `acf4766b`
- SHA-256 fingerprint: `acf4766bb0f726acbfadbd97c1234eaafdc2ff8442dbc7e56f4b8ac8528d336a`

Checkpoints served from that date hold an ECDSA signature and an ML-DSA-65 signature. Those served earlier hold the ECDSA one alone. The new key is an addition and does not replace `1dff5fe4`. In the `GET /v1/compliance/transparency_log/keys` response, `log_keys` includes the ML-DSA-65 key once it has begun signing.